Leaving a contract, data analyst Marcus wants to drop the former client's plugin catalog from Claude Code. He worries that a plugin he still relies on for his own work came from there, and he isn't sure what would disappear.

His concern is justified: removing a marketplace, which is Claude Code's name for such a catalog, can uninstall the plugins installed from it. The `/plugin` panel lets him see what is affected first. In a session, he runs `/plugin`, goes to the **Marketplaces** tab, selects the client's marketplace, and chooses **Remove marketplace**. That option lists the plugins he installed from the marketplace before he confirms, so he can check whether the one he needs is among them and decide from there.